A legal operations specialist has watched an attorney finish answering setup questions and now wants to open the saved answers to see them. He also wonders whether he needed to create a folder beforehand.

In the `regulatory-legal` plugin from anthropics/claude-for-legal, the `cold-start-interview` skill writes the completed practice profile, which includes the watchlist and materiality threshold, to this file:

```
~/.claude/plugins/config/claude-for-legal/regulatory-legal/CLAUDE.md
```

No folder has to exist in advance, because the skill tells Claude to create parent directories as needed. The layout of the file comes from a template at `${CLAUDE_PLUGIN_ROOT}/CLAUDE.md`, which Claude uses as the section scaffold. The two files share a name but have different jobs: the one under the plugin root supplies the structure, and the one under the config path holds the attorney's finished profile.